**`context`, `agent` and `background` in a Claude Code skill**

Three frontmatter fields in `SKILL.md` control subagent execution in Claude Code. `context: fork` runs the skill in a forked subagent context. `agent` picks which subagent type to use when `context: fork` is set. `background` applies only with `context: fork` and defaults to `true`, which runs the subagent in the background. Setting it to `false` waits for the subagent's result in the turn that invoked the skill.

```yaml
---
name: deploy
description: Deploy the application to production
context: fork
background: false
---
```